**Group membership present in terminal telemetry but absent from Desktop**

A user's terminal Claude Code telemetry may show every identity provider group while the same person's Claude Desktop and Cowork telemetry shows none. Check whether any group name includes `,` or `=`, and whether the percent-encoded list runs past 255 characters. Under either condition the Claude apps gateway does not shorten the value, and it sends the Desktop and Cowork data with no group list at all. The attribute dropped this way is `user.groups`.